**Q: My understanding is that the product-legal plugin stamps everything it drafts as privileged attorney work product. Correct?**

No. In the product-legal plugin from Anthropic's claude-for-legal repository, the practice profile (its configuration file) sets the header by role. It is prepended to launch review memos, feature risk assessments, marketing-claims analyses and triage replies.

Lawyers and legal professionals get:

`PRIVILEGED & CONFIDENTIAL — ATTORNEY WORK PRODUCT — PREPARED AT THE DIRECTION OF COUNSEL`

Non-lawyers get:

`RESEARCH NOTES — NOT LEGAL ADVICE — REVIEW WITH A LICENSED ATTORNEY BEFORE ACTING`

The header is toggled off for externally facing deliverables such as public FAQs, customer-facing letters and marketing-side communications. The profile also says to confirm the correct marking for your jurisdiction and matter before distribution.